**Workflow review: analyzing patient data with code written by Claude**

This review applies the advice of AI Fluency for Scientists, a beta course on Claude Academy, to a learner's run of its data-sharing exercise. The exercise assumes that the institution has approved an AI tool for unpublished research but not for patient data.

*Step reviewed: "I listed the columns in a new claude.ai chat and attached nothing."*
Approved. Claude receives the layout of the dataset and none of its contents.

*Step reviewed: "I asked Claude for the analysis code."*
Incomplete. Also ask Claude to make up a stand-in file, an invented dataset in the same format (40 rows in the course's example), and to test the code on it. Then ask how to run the same code on the real file on your own computer, outside Claude.

*Step reviewed: "I ran the code locally, it failed, and I was about to paste the output."*
Running it outside Claude is correct. Pasting needs a check first: read errors and results for patient or other restricted data before they go back into the chat.

That last check echoes the cards that the exercise asks learners to sort, since one of them is an error screenshot with patient sample IDs in the background. The other six are a script with a password or API key in it, a rare disease table that drops names but keeps ages and dates, controlled-access human genomic data, a collaborator's emailed unpublished data, a result that the lab may want to patent, and the lab's own mouse cell line results with no outside agreements.